**List Plugin Marketplaces (Claude API)**

List Plugin Marketplaces is the Claude API endpoint at `GET /v1/organizations/plugin_marketplaces`. It returns the plugin marketplaces that hold an organization's Plugins, sorted with the newest first. The result includes two kinds of marketplace: those owned by the organization and the personal ones that belong to individual members. The endpoint is part of the beta Plugins API, which only Claude Enterprise organizations can use.

```bash
curl https://api.anthropic.com/v1/organizations/plugin_marketplaces \
    -H 'anthropic-version: 2026-10-21' \
    -H "Authorization: Bearer $ANTHROPIC_API_KEY"
```